**Handing a Claude Tag thread to a teammate**

A Claude Tag thread in Slack is ready to share as it stands, because anyone in the channel can steer the session by replying in the thread. To hand it off, invite the teammate to the channel. For a public channel, sharing the thread link works too. The teammate then continues the work in that same thread, with no need to mention @Claude again and no need to start over.